A caller to a travel agency reads six digits aloud from the booking page. Tomás, who is building the staff portal, needs to know what should happen between the employee typing those digits and the caller's page appearing.

In the typical Zoom Cobrowse SDK production flow described by the zoom-cobrowse-sdk skill (from the partner-built Zoom plugin in anthropics/knowledge-work-plugins), the agent has `role_type=2` and joins second, after the customer has started the session. The steps are:

1. The agent enters the customer's PIN.
2. The backend validates the PIN and the session state.
3. The backend returns an agent JWT, the signed token for that role.
4. The agent opens the Zoom-hosted desk iframe.

Teams using BYOP (Bring Your Own PIN) mode can open a custom npm agent UI at the last step in place of the iframe.